The internal status board at a freight-quoting company shows when its trace export from the Claude API last worked. After a cleanup removed an old beta header from the board's HTTP calls, the "last success" cell went blank, and a teardown job stopped logging which record it had deleted.

Both symptoms come from renamed response fields in the telemetry destinations API, which manages where Claude sends OpenTelemetry spans. Without `anthropic-beta: telemetry-destinations-2026-08-11`, the health fields sit one level deeper, under `traces`:

| Beta name | Name without the header |
| --- | --- |
| `delivery_health.last_success_at` | `delivery_health.traces.last_success_at` |
| `delivery_health.last_error_at` | `delivery_health.traces.last_error_at` |
| `delivery_health.last_error` | `delivery_health.traces.last_error` |

The delete response changed as well. Where the beta returned `id`, it now returns `telemetry_destination_id`. The board should read `delivery_health.traces.last_success_at`, and the teardown job should log `telemetry_destination_id`.